A `/ship` or `/steward` watch in Claude Code, Claude's ongoing work on your pull request, needs three things from you while it runs: the session stays open, the computer stays awake, and the pull request's branch stays checked out. Claude makes its edits in the checkout that you use. Begin your next change in a different folder, such as a second clone of the repository, and open another Claude Code session there.